Custom connectors using remote MCP link Claude to servers that speak the Model Context Protocol (MCP) over the internet. They are available on Claude, Cowork, and Claude Desktop. Six plans include them: Free, Pro, Max, Ultra, Team, and Enterprise. The Free plan carries a restriction, since a Free user is limited to one custom connector.